Zero commits and zero changed lines for an active Claude Code user are possible results when an organization uses customer-managed encryption keys. To protect data, Anthropic leaves some Claude Code and Cowork details out of usage analytics in that setup. Pull requests can be undercounted too. These numbers are therefore unsuitable for measuring how much such an organization uses Claude Code. In Claude Enterprise Analytics API user activity, the affected fields sit under `claude_code_metrics.core_metrics`: `lines_of_code` and `commit_count` can read zero, while `pull_request_count` can run low.